**My iPhone hasn't updated Claude in ages. Work says we're on Claude Enterprise with a customer-managed key. Does the app version matter when I search my chats?**

Yes, check it against 1.260916. In Claude for iOS versions earlier than 1.260916, chat search sends what you type in the request URL, so the terms might be logged outside your organization's customer-managed encryption key (CMEK). Moving to 1.260916 or later keeps chat search terms out of the URL. That fix is about chat search. Name-lookup boxes, including the search panel in the mobile app's side menu, are separately listed as sending typed terms in the URL.